A review that handles California and Texas identically is one result of leaving setup generic, along with a default escalation matrix, default high-risk termination flags and a default jurisdiction table. The cause is that all of the plugin's commands draw on the configuration written during the interview. Real reporting lines, real hiring and termination triggers and the real footprint separate "an employment AI tool" from "a tool that knows where your people are and what has bitten you before." The employment-legal plugin's cold-start-interview skill (anthropics/claude-for-legal) gives Claude this case to make when a user objects to the time cost.